**Q: Permission rules in the TypeScript Agent SDK: just allow or deny? And what goes into a rule?**

There are three behaviors, since `"ask"` is valid too. A rule itself is a small object that names a tool:

```typescript
type PermissionBehavior = "allow" | "deny" | "ask";

type PermissionRuleValue = {
  toolName: string;
  ruleContent?: string;
};
```

`toolName` is required and `ruleContent` is an optional string, so an object with only `toolName` is a valid `PermissionRuleValue`. The behavior is not a field of the rule. Both types meet in the `addRules`, `replaceRules` and `removeRules` variants of `PermissionUpdate`, the SDK's type for permission changes, where `rules` holds an array of `PermissionRuleValue` objects and `behavior` sits beside it.